The `ANTHROPIC_BASE_URL` variable tells the Anthropic Python SDK to reach a different server, doing from the environment what the `base_url` argument does in code. With the variable set to an address like `http://my.test.server.example.com:8083`, the constructor call does not have to include that address. For comparison, the in-code version looks like this:

```python
from anthropic import Anthropic

client = Anthropic(base_url="http://my.test.server.example.com:8083")
```